**Detecting install trouble from Claude Code's JSON output**

A script that installs Claude Code plugins can tell apart two things about a plugin's install command: whether it wrote to stderr, and whether it failed. An error exit, a kill or a timeout is reported by `commandFailed`. Output on stderr is reported by `commandPrinted` being true. The two fields appear in the results of `claude plugin install --json`, where version 2.1.330 introduced them on November 20, 2026.